Moving a large codebase to a new framework can be split by service, each with its own dependencies, test suite and deployment configuration. In Anthropic's example, a coordinator gives each service to a worker agent that handles dependency updates, code changes, test fixes and validation autonomously, and the coordinator then collects the migrations and runs system-wide integration tests. For independent subtasks that benefit from sustained, multi-step work, Anthropic recommends this design, where workers run as independent processes, claim tasks from a shared queue and signal completion. The pattern is called agent teams.